In a media company's platform team, Ingrid keeps a config file of base addresses for every service. Her group reaches Claude through Google Cloud (Anthropic managed), and she needs the full address for registering an encryption key.

That operation is Create External Key, which creates a KMS key config owned by the caller's organization. On Google Cloud (Anthropic managed) the POST goes here:

```
https://claude.googleapis.com/v1/projects/$ANTHROPIC_GOOGLE_CLOUD_PROJECT/locations/global/claudeOrganization/invoke/v1/organizations/external_keys
```

The host is `claude.googleapis.com`, and her project fills the `$ANTHROPIC_GOOGLE_CLOUD_PROJECT` slot. After it come `locations/global`, `claudeOrganization` and `invoke`, followed by the usual path `/v1/organizations/external_keys`. Ingrid notices that `v1` appears twice, which is correct: once directly after the host and once after `invoke`. She can store everything up to `invoke` as the base address and append the endpoint path. The curl example for this URL authenticates with a Google access token sent as a Bearer token.